Sofia's remote MCP (Model Context Protocol) server sits behind a gateway that expects two custom HTTP headers on each request. She had been running a small local proxy just to add them while testing.

The MCP Inspector's `--header "Name: Value"` flag makes the proxy unnecessary. It sets an HTTP header for an HTTP or SSE server and is repeatable, so each header gets its own flag:

```bash
mcp-inspector --server-url https://api.example.com/mcp --transport http \
  --header "X-Tenant: acme" --header "X-Env: staging"
```

All three clients (web, CLI, and TUI) define the flag, with one condition in the web client: it requires an ad-hoc HTTP or SSE server, meaning one named directly on the command line as above. If Sofia loads servers from a `--catalog` or `--config` file, the web client rejects `--header`, while the CLI and TUI apply it on top of the file's settings.